**Three `build-mcp-app` references compared: messages, payloads and abuse**

An MCP app involves three parties: the server, the host (the chat application, such as Claude) and the widget, an interactive component that the host renders inline. Three reference files in the `build-mcp-app` skill, from the `mcp-server-dev` plugin in anthropics/claude-plugins-official, address traffic involving these parties, and each looks at a different aspect of it.

| File in `references/` | Concern | Topics |
|---|---|---|
| `apps-sdk-messages.md` | The `App` class API | Widget ↔ host ↔ server messaging; lifecycle and supersession |
| `payload-budgeting.md` | The size of what a tool returns | Host tool-result size caps; prune-then-truncate; heavy assets via `callServerTool` |
| `abuse-protection.md` | Guarding the server | Anthropic egress CIDRs; tiered rate limiting; `trust proxy`; response caching |

A developer who wants to know how a widget exchanges messages with its host and server, or how lifecycle and supersession work, reads `apps-sdk-messages.md`, because that file documents the `App` class.

When the concern is how much data can travel in a result, `payload-budgeting.md` applies. Hosts limit the size of tool results, and the file presents pruning followed by truncation as its approach, with heavy assets fetched through `callServerTool`. That call is how a widget reaches a widget-only helper tool, such as a geometry or image fetcher.

The third file, `abuse-protection.md`, shifts attention from the widget to the server. It deals with Anthropic's egress CIDRs, meaning outbound IP address ranges, with rate limiting arranged in tiers, with the `trust proxy` setting, and with caching of responses.